**Imports and builders for a first Java request to Claude on Bedrock**

Five imports and two builders get a prompt from Java to Claude Opus 4.6 on Amazon Bedrock. One builder describes the request, and the other produces the client. Use the last major SDK version before API version `2026-10-21`; with that newer API version, this model can return a 400 error on Bedrock.

```java
import com.anthropic.bedrock.backends.BedrockBackend;
import com.anthropic.client.AnthropicClient;
import com.anthropic.client.okhttp.AnthropicOkHttpClient;
import com.anthropic.models.messages.Message;
import com.anthropic.models.messages.MessageCreateParams;

void main() {
    AnthropicClient client = AnthropicOkHttpClient.builder()
        .backend(BedrockBackend.fromEnv())
        .build();

    Message message = client.messages().create(
        MessageCreateParams.builder()
            .model("global.anthropic.claude-opus-4-6-v1")
            .maxTokens(256)
            .addUserMessage("Write a one-line greeting.")
            .build()
    );

    IO.println(message.content());
}
```

Bedrock routing and the default AWS credential provider chain both come from `BedrockBackend.fromEnv()`.